A user opens the **Add** menu on the plugins page in claude.ai or the Claude desktop app and finds both creation entries missing, with no **Create a plugin** and no **Create with Claude**. The explanation is that plugin creation is unavailable for that account. Possible causes include the organization having turned it off and the way the IT department has configured the desktop app, since either of these can disable plugin creation.